Code execution and file creation in Claude is most powerful with network access enabled, since Claude can then install new packages, pull in real-time data and interact with web services. For cautious Team and Enterprise organizations, Anthropic recommends a phased approach. First, start with network access off, the most secure configuration, though connectors and artifacts can still send data. Second, enable package managers such as pip and npm. Third, add specific domains to an allowlist as business requirements call for them.